A caller tells Amazon Bedrock which Claude Managed Agents memory store to archive by putting the store's ID in the URL path, between `memory_stores/` and `/archive`. Such an ID is a string that begins with `memstore_`. The parameter that carries it is named `memory_store_id`, and the beta endpoint `POST /anthropic/v1/memory_stores/{memory_store_id}/archive` has no other path parameter. Archiving the store selected this way is irreversible.